`zoomAccessToken` and `meetingNumber` swap roles between the two meeting methods of the Zoom Meeting SDK React Native wrapper. `startMeeting` requires `zoomAccessToken` and treats `meetingNumber` as optional, while `joinMeeting` requires `meetingNumber` and treats `zoomAccessToken` as optional. The Wrapper API Reference in the partner-built Zoom plugin for Claude lists `userName` as required in both configs.

```ts
startMeeting(config)  // required: userName, zoomAccessToken
joinMeeting(config)   // required: userName, meetingNumber
```